Claude Code shows a confirmation dialog before it enters the permission mode called bypassPermissions. Skipping that dialog is the job of `skipDangerousModePermissionPrompt`. Take care over where you put the key, because the project settings file `.claude/settings.json` is excluded from its scope. It belongs in your user file (`~/.claude/settings.json`), the local file (`.claude/settings.local.json`), or managed settings from your organization.